**I'm new to Claude on Google Cloud and noticed an "Anthropic managed" label. Does that label change how long our data is kept?**

It tells you whose policy applies. Claude Models on Google Cloud (Anthropic managed) follows the same data retention policy as the first-party Claude API, with Anthropic as the data processor. You can request zero data retention (ZDR) from your Anthropic account representative; it is available on request and enabled per organization. HIPAA readiness, which is meant for organizations handling protected health information, applies to the eligible features that this platform supports. The other offering, Claude Models on Google Cloud (Google managed), works differently: the cloud provider is the data processor, and you consult that platform's own retention and compliance documentation.